**`ClaudeAgentOptions(mcp_servers=...)` with an HTTP server in Python**

`ClaudeAgentOptions` in the Python Claude Agent SDK (`claude_agent_sdk`) takes an `mcp_servers` dictionary. An entry with `"type": "http"` and a `"url"` connects a Model Context Protocol (MCP) server over HTTP, and `allowed_tools` permits its tools. The options go to `query()`, and the answer is read from a `ResultMessage` whose `subtype` is `"success"`.

```python
import asyncio
from claude_agent_sdk import query, ClaudeAgentOptions, ResultMessage


async def main():
    options = ClaudeAgentOptions(
        mcp_servers={
            "claude-code-docs": {
                "type": "http",
                "url": "https://code.claude.com/docs/mcp",
            }
        },
        allowed_tools=["mcp__claude-code-docs__*"],
    )

    async for message in query(
        prompt="Use the docs MCP server to explain what hooks are in Claude Code",
        options=options,
    ):
        if isinstance(message, ResultMessage) and message.subtype == "success":
            print(message.result)


asyncio.run(main())
```